**Configuring the Zoom Cobrowse SDK**

Anthropic's knowledge-work-plugins repository on GitHub holds a partner-built Zoom plugin, a Claude plugin for planning, building and debugging Zoom integrations. One of its skills is `cobrowse-sdk`, and that skill carries an API reference at `references/api-official.md`. The file covers four topics for the Zoom Cobrowse SDK: initialization, config options, methods and events. This passage deals with the first two.

Initialization is a single JavaScript statement that passes a config object to the `ZoomCobrowse` constructor:

```javascript
const cobrowse = new ZoomCobrowse(config);
```

The reference lists six options for that object, which can be read as three pairs.

The first pair consists of two strings. `sdkKey` holds the developer's SDK Key, and `token` holds a JWT token.

The second pair has two different types. `features.annotations` is a boolean that enables annotations. `masking.selectors` is an array, and its entries are the CSS selectors to mask.

The third pair concerns PINs, the codes with which an agent joins a session. `byop.enabled` is a boolean that switches on custom PINs, and `byop.pin` is a string that carries the custom PIN value.

Counted by type, the six options are three strings (`sdkKey`, `token`, `byop.pin`), two booleans (`features.annotations`, `byop.enabled`) and one array (`masking.selectors`). The object that the constructor returns, named `cobrowse` in the reference's examples, is the one on which all methods are called and all events are subscribed.